Ben hosts a weekly trivia night over video. His bot should post a greeting that the whole room sees and send a hint to one struggling player without the others reading it.

In-session messaging in the Zoom Video SDK for Linux goes through the chat helper, an `IZoomVideoSDKChatHelper` that `getChatHelper()` returns from the SDK object. The Zoom plugin's Linux guide in anthropics/knowledge-work-plugins shows one method for each audience:

```cpp
IZoomVideoSDKChatHelper* chat = video_sdk_obj->getChatHelper();
chat->sendChatToAll("Hello!");
chat->sendChatToUser(user, "Private message");
```

`sendChatToAll` takes just the message text and sends it to everyone in the session, which suits the greeting. `sendChatToUser` takes the recipient first and the text second, and it sends a private message to that one participant. For the hint, Ben passes the player's user object as `user`.